When the last host is deleted from **Allowed egress hosts** in the in-app configuration window of Claude Desktop on third-party (3P), the result is an empty egress allowlist. The only hosts it still allows are the ones a plugin declares for the command-line tool that it adds to the sandbox of Claude's virtual machine. The window labels this state **None, except plugins’ hosts**, or **Allow none** in versions earlier than 19.9903.0.